**When users cannot tell that an answer is based on your document**

A user asks how Earth's atmosphere formed, and Claude replies in detail using a document your application sent through the Claude API. From the user's side, nothing shows that a document was involved. The reply could just as well have come from training data, and there is no way to check it. What closes this gap is a visible path leading from the response to the material behind it, which the Claude API provides through its citations feature.